**Margin comments on a draft plan for offering EFS on Google Cloud**

The draft below comes from a platform, a company serving Claude to its own end customers from a Google Cloud project. It plans to adopt Enterprise Frontier Safeguards (EFS, in beta, or Preview in Google Cloud's terms) on Claude models on Google Cloud (Google managed).

> "We'll use the Anthropic organization we created through Google Cloud Marketplace."

That organization doesn't qualify. EFS needs one on the Claude Console (platform.claude.com) that was created as a company, outside Marketplace. Whoever runs the setup must be Organization Admin in it.

> "EFS goes on our live serving project to save time."

Pick a different project. Requests from it can be refused during setup, so it must carry no production traffic. It also has to be reserved for end customers with EFS, and you need the Owner role on it. Three situations call for a talk with the Anthropic account team beforehand: another of your Anthropic organizations uses the project, you use domain-restricted sharing, or you use VPC Service Controls.

> "One user profile will cover all customers."

Create one per end customer in your Anthropic organization, and send its ID with each request made for that customer. Everyone's requests pass through your EFS-enabled project, and the separate profiles are what allow one customer's issue to be isolated from the rest.

> "Eligibility: nothing to check."

Add two limits. EFS is not for traffic that includes protected health information (PHI), even under a Business Associate Agreement (BAA) with your cloud provider. And if your company has a BAA with Anthropic, EFS isn't currently available to your organization on this platform.